A key doesn't have to be missing, invalid, or deleted to be rejected when signing out a Claude Enterprise member. One that was created for a parent organization, with no binding to a single organization, is refused in the same way as in those three cases. For all four, the Admin API's beta endpoint `POST /v1/organizations/users/{user_id}/sign_out` answers with 401.